**Q: My understanding is that the claude-quickstarts Slack Managed Agents bridge posts whatever the agent has written every time the session goes idle. Correct?**

Not quite. The bridge reads the idle event's `stop_reason`, the field that says why the session stopped, and posts the agent's reply only when it is `end_turn`.

With `requires_action`, which happens when an `always_ask` tool is waiting for approval, the bridge posts a warning that the agent is waiting on an approval nobody can give, and it leaves out the half-finished preamble. Three other stop reasons also produce a warning instead of the reply: `budget_reached`, `refusal` and `retries_exhausted`.